**"EFS: GA or beta? Which contract covers it?"**

It's in beta. Enterprise Frontier Safeguards (EFS) is one of the ways an organization gets access to customer-managed keys on Claude Platform, meaning encryption keys that you hold in AWS KMS, Google Cloud KMS, or Azure Key Vault. Enterprise Data Controls is the other way.

As for the contract, EFS is available under your agreement with Anthropic. Examples of that agreement are the Internal use only terms, the Commercial Terms of Service (anthropic.com/legal/commercial-terms), and the Service Specific Terms (anthropic.com/legal/service-specific-terms).